**Incident review: intermittent 400 errors in a nightly cleanup step**

Consider a nightly job whose owner wants each Claude Managed Agents session archived once its work is finished. The TypeScript client read the session's server-sent events (SSE) stream, broke out on a final `session.status_idle` event, and called `client.beta.sessions.archive(session.id)` on the next line. Some nights the call succeeded, and on others it returned a 400 with "cannot delete/archive while running."

**Cause.** The stream announces `session.status_idle` slightly ahead of the status that a query for the session returns. An archive sent inside that gap finds a session still recorded as running. `sessions.delete()` is exposed to the same race.

**Fix.** The job now waits for the queryable status to catch up, checking at most 10 times with 200 ms between checks:

```ts
let s
for (let i = 0; i < 10; i++) {
  s = await client.beta.sessions.retrieve(session.id)
  if (s.status !== 'running') break
  await new Promise(r => setTimeout(r, 200))
}
if (s?.status !== 'running') {
  await client.beta.sessions.archive(session.id)
}
```

A session that still reports `running` after those 2 seconds or so is not archived. The job leaves it to settle or escalates it.

**What the fix does not cover.** Polling settles the timing race only. If the session has an open workflow run, its status is an insufficient signal: archive or delete might answer with a 400 although the session is `idle`, and an archive that goes through ends the run. For such sessions the job must first ask the agent to stop its runs, or wait for every run to end.